Getting a pull request's changes analyzed, asking how a piece of architecture works, or having a simple fix, a refactoring or even a new feature implemented can all happen through GitHub comments and PR reviews. In each case Claude does the answering, suggesting or implementing. These are listed features of Claude Code Action, found in the repository anthropics/claude-code-action.